**Do I paste my AppRole secret ID straight into the server's YAML?**

You don't. With the `approle` login method, a self-hosted Claude Managed Agents server authenticates to HashiCorp Vault using two values. The role ID sits in the settings file as `approle.role_id`. The secret ID lives in a separate file, and `approle.secret_id_file` tells the server where to read it:

```yaml
secret_store:
  type: hashicorp_vault
  address: https://vault.internal:8200
  prefix: cma-server/prod/
  approle:
    role_id: <role-id>
    secret_id_file: /run/vault/secret-id
```

`approle` fits a server that runs on a host, under Docker Compose, or from the server Helm chart. It's one of three login methods, and only one may be set, so leave out `kubernetes` and `token_file`.